Mei builds an agent that processes text submitted by the public. She's concerned that hidden instructions in one submission could trick it into contacting some stranger's server, and a line in the prompt saying "don't do that" feels too weak.

Network-level control is what the Kubernetes tier of the Claude Cookbook recipe "Hosting your agent" adds. It locks down egress, meaning outbound traffic from the agent, with two pieces working together: a Kubernetes NetworkPolicy and an allowlisting proxy. With them in place, a prompt-injected agent can reach api.anthropic.com and nothing else.

The lockdown belongs to the machinery around the container, so the Python Claude Agent SDK image and HTTP interface stay identical to the Docker and Modal tiers. Needing network-level egress control is one of the recipe's reasons to move up from Modal. The manifests are in `hosting/kubernetes/`.